`client.UserProfiles.Create(...)` makes a user profile in the Claude API C# SDK, and the id it returns is what ties a Messages request to that profile. The id goes into `UserProfileID` on `MessageCreateParams`. User profiles are non-beta. Profiles that already exist are read with `client.UserProfiles.Retrieve(id)` or `client.UserProfiles.List()`. Here `profileId` holds the returned id:

```csharp
var message = await client.Messages.Create(new MessageCreateParams
{
    Model = "claude-opus-5-6",
    MaxTokens = 1024,
    UserProfileID = profileId,
    Messages = [ new UserMessageParam { Content = "Hello, Claude" } ],
});
```